**`curl -G` with `-d` for Get Messages Usage Report**

Get Messages Usage Report is a `GET` endpoint of the Claude API that takes its inputs as query parameters. Curl calls to it therefore combine `-G` with `-d` to send `starting_at`:

```bash
curl -G https://api.anthropic.com/v1/organizations/usage_report/messages \
    -H 'anthropic-version: 2026-10-21' \
    -H "Authorization: Bearer $ANTHROPIC_API_KEY" \
    -d 'starting_at=2024-10-30T23:58:27.427722Z'
```

The value of `starting_at` is an RFC 3339 timestamp, and buckets that start on or after it are returned. Note that the endpoint is in the legacy Usage and Cost API, so new integrations should choose `GET /v1/organizations/analytics/usage`.